Half off input and output is what the Batch API offers against base rates of $1 and $5 per million tokens. Caching changes the bill in another way: writing a million tokens to the 1-hour cache costs $2, writing them to the 5-minute cache costs $1.25, and reading a million cached tokens costs $0.10. This set of prices is the rate card of Claude Haiku 4.5, the legacy Haiku model on Claude Platform.